A market-research firm wrapping up a client engagement plans to shut down the client's workspace on Claude Platform today and fetch the survey-analysis outputs next week. The developer also assumes the shutdown will clear out the uploaded transcripts.

Both assumptions are wrong. The firm is archiving the workspace because the client's user profile, the per-customer record with a `uprof_` ID, can't be deleted while it's attached to an unarchived workspace. Archiving is permanent and halts every request through the workspace. It leaves the workspace's files and message batch results in place, yet afterward you can neither download nor delete them.

The data work has to happen first. The developer should download the batch results and files that the firm still needs, delete whatever it has to erase, and only then archive the workspace through the Admin API (admin access required) or the Claude Console.